`DELETE /v1/organizations/users/{user_id}`, the Admin API endpoint for removing a Claude Enterprise member, has two restrictions. First, it cannot remove a member who holds an administrative role, meaning `owner`, `membership_admin`, or `primary_owner`. Second, if the organization's identity provider manages membership through SCIM provisioning, removal requests return 400. In that setup the identity provider is the only place where the member can be removed.